**Worked example: what a weekly `setup renew-cert` run does over 90 days**

Suppose an operator runs an MCP tunnel on Claude Platform (MCP tunnels are in research preview) with Docker Compose. The tunnel's proxy presents a server certificate signed by a CA that the setup component generated and stored. The operator schedules this command every seven days:

```bash
docker compose run --rm setup renew-cert --output dir:/data --renew-before=720h
```

`setup renew-cert` signs a fresh server certificate with the stored CA, and it does so without calling the API. The `--renew-before` flag adds a condition: when the current certificate has more than the given duration left, renewal is skipped. Here 720 hours equals 30 days.

The current certificate was issued on day 0 with the default `--cert-duration` of `2160h`, which is 90 days.

| Run | Validity left | Result |
| --- | --- | --- |
| Day 7 | 83 days | No-op |
| Day 35 | 55 days | No-op |
| Day 56 | 34 days | No-op |
| Day 63 | 27 days | New certificate issued |
| Day 70 | 83 days | No-op |

On day 63 the remaining validity is no longer above 30 days, so the command renews. Because the command line sets no `--cert-duration`, the replacement is again valid for 90 days, and the run on day 70 finds 83 days left. This skipping behavior makes `--renew-before=720h` safe on a fixed schedule.

Removing the flag changes every row of the table. `--renew-before` defaults to `0`, which means always renew, so each weekly run would issue a new certificate regardless of how long the existing one had left.